Pasting a book manuscript or a large data export into a Claude API prompt raises a question of layout: where do the editing directions and the question go? They go below the material. The long text opens the prompt, followed by whatever instructions, examples and query apply to it, an order that lifts performance on every Claude model. This recommendation belongs to long context prompting, the guidance that takes effect when documents or data-rich inputs run to 20k+ tokens.